Whether a client review is quarterly, annual or ad hoc, the tax picture in the prep document comes from the same place: the look-back report for the latest tax year with a filed return. It supplies filing status, AGI, taxable income, deductions, dividends, capital gains, federal and state tax, both sets of bracket tables and the tax year itself, as the estate platform (Wealth.com is the example) reports them. This instruction belongs to `/pre-meeting`, a skill in Anthropic's Claude for Financial Advisors plugin.